Freezing `system` and the opening message at their last-sent form protects only the thinking that Claude produced after their most recent change. A harness that freezes them in a running conversation and appends file updates as `tool_use` / `tool_result` pairs should therefore ask whether either one changed earlier. When one did, each request also has to set `prefix_mismatch_behavior` under `thinking.block_binding` to `"drop_block"`, a setting that needs `adaptive` thinking.

```
thinking.block_binding.prefix_mismatch_behavior = "drop_block"
```